Hannah's nonprofit points Claude Desktop at its bootstrap server, the HTTPS endpoint that returns each user's configuration, through a local configuration file on every laptop. To stop the approval prompts, she pushed one small policy through device management containing only `trustBootstrapDelivery`. The next morning the laptops no longer used the server address from the file.

Delivering only that key through device management makes the whole installation managed. Claude Desktop then ignores the local file entirely, including its `bootstrapUrl`.

When the rest of the configuration is a local file, `trustBootstrapDelivery` belongs in that same file, next to `bootstrapUrl`. Hannah's fix is to withdraw the one-key policy and add the key to the local file. The key is accepted from device management or the local configuration file only, so placing it in the bootstrap response would not work either.